Mei-Lin looks after cloud infrastructure for a logistics company whose developers use Claude Code through Amazon Bedrock. Claude Code picks its cross-region inference profile from the team's `AWS_REGION` value, but she wants requests to favor a different profile.

Claude Code 2.1.224 added an environment variable for that choice: `ANTHROPIC_BEDROCK_REGION_PREFIX`. On Bedrock, it makes Claude Code prefer a specific cross-region inference profile over the one derived from `AWS_REGION`. She sets the variable in the environment where Claude Code runs.

A later release, 2.1.354, documents one value for it:

```bash
ANTHROPIC_BEDROCK_REGION_PREFIX=global
```

According to the 2.1.354 notes, this value moves all models to global profiles, so its effect is not limited to a single model.